Nadia administers Claude Code for a logistics company. She wants coding sessions on the company's own servers to stay out of Slack, and so far she has only asked developers not to use it there.

A policy setting does this properly. In a Claude Code self-hosted environment (public beta on Team and Enterprise plans), where cloud sessions run on runners inside your network, a claude.ai connector such as Slack is filtered with the `allowedMcpServers` and `deniedMcpServers` policy settings.

Claude Code applies both settings to three groups: the connectors Anthropic delivers, the MCP servers seeded from the runner host, and the servers users add. That reach has a side effect Nadia should plan for. If she deploys an allowlist meant for other servers, Claude Code blocks the delivered connectors too, including GitHub and Linear, unless she adds entries matching Anthropic's proxy paths for them.